Code w/ Claude 2026 Tokyo was recorded, and the recordings are available to replay. They include keynotes, demos, and conversations with the teams behind Claude. The Tokyo event's agenda featured talks on a Founder stage and a Builder stage, with sessions primarily in English and some in Japanese.